Olu, a QA engineer, placed review instructions in two folders on a protected branch: `api/Tests/` and `api/integration-tests/`. Pull requests touching the second folder get his checks, while the first folder's checks never appear.

Code Review, Claude Code's pull request reviewer, skips any `REVIEW.md` (its file of review-only instructions) that sits in or below a subdirectory on an exclusion list. The list covers test, example, generated-code and third-party names. Matching ignores case, applies at any depth, and requires the whole subdirectory name. `Tests` therefore matches the listed name `tests`, while `integration-tests` matches nothing. To get his missing checks applied, Olu moves them to the root `REVIEW.md` or to a parent subdirectory's `REVIEW.md` that Code Review reads, such as `api/REVIEW.md`.